**Parsing the list of groups with Claude Code managed settings**

Code that parses the response of `GET /v1/organizations/claude_code/managed_settings/rbac_groups` (beta, Claude Enterprise only) handles two top-level fields: `data` and the pagination token `next_page`. Every element of `data` has five fields, with an ID that starts with `rbac_group_` and a `type` that never varies:

```json
{
  "type": "claude_code_rbac_group_managed_settings_summary",
  "rbac_group_id": "rbac_group_012rppKaSVsmTo6NqRDXQXNF",
  "rbac_group_status": { "type": "active" },
  "created_at": "2019-12-27T18:11:19.117Z",
  "updated_at": "2019-12-27T18:11:19.117Z"
}
```

The Claude Code Managed Settings API names this element `BetaClaudeCodeRBACGroupManagedSettingsSummary`.